# Four assumptions about EFS customer-owned storage that do not hold

Enterprise Frontier Safeguards (EFS, beta) can keep a workspace's Sealed Safety Data in a bucket in your own cloud account. These corrections use a Google Cloud Storage bucket.

**"Anthropic keeps a spare copy if my bucket fails."** Anthropic-managed storage does not take over. Anthropic retries a failed write, gives up by about 72 hours after the request, and deletes the data, which nobody can recover. You need the bucket restored sooner, within about 46 hours of the request, with each workspace still on it.

**"Active means data is being stored."** The **Active** label in the Claude Console (`active` in the Admin API) says only that one or more workspaces are set to use the bucket. It can appear before the first object does.

**"Objects in `slab/` prove that everything works."** That folder shows the arrival of Sealed Safety Data, and it says nothing about Transcripts or Safety Cases. On a bucket that another workspace already writes to, new objects also fail to show that your latest workspace change took effect. Ask your Anthropic account team before sending real traffic in that case.

**"The setup file covers my reviewers."** It gives your team no access for reviewing Safety Cases. You grant list and read access yourself in Google Cloud IAM, restricted to five folders inside your organization's folder: `transcripts/`, `review-cases/`, `review-summaries/`, `review-notices/`, and `review-responses/`. Responding also takes create access, which belongs on `review-responses/` only.

A related mistake concerns `draining`. It means that the bucket served at least one workspace before and serves none now. The bucket and Anthropic's access to it still have to stay in place.